Hardcoded subagents were part of the original inventory agent in Anthropic's StockPilot workshop (Code with Claude 2026). A subagent, in the workshop's terms, is a separate agent with its own context window and its own goal, and the inherited agent had 3 of them hardcoded. In the workshop's measured decomposition that count dropped to 0, and delegation became a runtime decision.